A developer building a recipe archive app in Go receives cookbooks in several forms: scanned files on disk, links to files online, and pasted text. She starts writing a separate builder function for each kind, and she wonders which media type string and type label each one needs before it goes to Claude.

The Anthropic Go SDK for the Claude API makes those separate builders unnecessary. Its generic helper `anthropic.NewDocumentBlock` creates a document block, the piece of message content that carries a PDF or other document. The helper accepts any document source type, and `MediaType` and `Type` are set automatically, so she never fills them in.

```go
doc := anthropic.NewDocumentBlock(anthropic.Base64PDFSourceParam{Data: b64}) // b64: base64-encoded PDF
```

Her code only chooses the source struct that matches the input. The same helper call wraps whichever source she picks, and the result goes into `anthropic.NewUserMessage`.